Before approving a rewrite, a skeptical architect at a web agency asks for evidence that a ported program can end up smaller or quicker than the one it replaced. Anthropic published figures in July 2026 for Bun, which Jarred Sumner moved from Zig to Rust with Claude Code. On size, the Rust port's binary was 19% smaller on Linux and Windows. On speed, cross-language optimization made it 2–5% faster across HTTP serving and real-world workloads like `next build` and `tsc`. Anthropic cites these results in calling the new codebase "measurably better," while also noting that every migration has tradeoffs. The numbers are Anthropic's report on this one project, and the size figure is stated for those two operating systems.